An MCP (Model Context Protocol) server that nobody on the team remembers adding shows up in Amara's data-pipeline agent. She has been searching configuration files by hand to work out where it was defined.

The TypeScript Agent SDK reports this in `SDKSystemMessage`, the initialization message with `type: "system"` and `subtype: "init"`. Each entry in its `mcp_servers` array has a `name`, a `status` and an optional `source`. The `source` value says where the server's definition came from, and it uses the same values as the `source` field of the `McpServerStatus` type.

```typescript
if (message.type === "system" && message.subtype === "init") {
  for (const server of message.mcp_servers) {
    console.log(server.name, server.status, server.source ?? "not reported");
  }
}
```

The `source` field requires Agent SDK v0.3.274 or later. If Amara's project is on an older release, she needs to upgrade `@anthropic-ai/claude-agent-sdk` before relying on it.